Olek supports a claims chat in which adjusters paste large files one after another. Most turns are quick, but partway through a session a single reply takes much longer than its neighbours. The app is set to condense history automatically once the prompt reaches a certain size.

That pause is how threshold-triggered compaction works on the Claude API. Compaction replaces earlier turns with a summary so the conversation stays within the context window. When it is triggered at a token threshold, the request that crosses the threshold writes the summary first and answers afterwards, which adds the wait to the user's turn.

Olek cannot set the trigger arbitrarily low, because 50K tokens is the lowest threshold the API accepts. To take the wait off the adjuster's turn, he can request the summary on demand in a separate request that runs in the background.